**When Opus 4 and Opus 4.1 were flagged as deprecated in Java**

Claude Opus 4.1 received its deprecated marking in Anthropic's Java library on 2026-06-05, several weeks after Sonnet and Opus 4 received theirs on 2026-04-14. The April change belonged to release 2.25.0 of the Anthropic Java SDK, and the June change for Opus 4.1 belonged to release 2.37.0.